**Repeating a workflow until a stop condition**

A workflow that repeats until some stop condition is met is called an agent loop. Anthropic's "Steering Claude Code" article, dated June 18, 2026, named two Claude Code features as the building blocks for designing such loops. One is the hook, a user-defined command, HTTP endpoint or LLM prompt fired on a lifecycle event. The other is the skill, a dynamically loaded folder of instructions kept in `.claude/skills/`.